**Payload claims of a Zoom Cobrowse SDK JWT**

The payload of a Zoom Cobrowse SDK JWT (JSON Web Token) is made of six claims, the named fields that the token carries. The authorization reference in the partner-built Zoom plugin lists them with these types and meanings.

| Claim | Type | Description |
|---|---|---|
| `user_id` | string | Unique user identifier |
| `app_key` | string | Your SDK Key |
| `role_type` | number | 1 = customer, 2 = agent |
| `user_name` | string | Display name |
| `iat` | number | Issued at timestamp |
| `exp` | number | Expiration timestamp |